**Q: My eval prints "accuracy: 0.71" and exits. Enough for hill-climbing my Claude app?**

An aggregate score alone is not enough. Hill-climbing, as in the `/claude-api hillclimb` flow, means repeatedly running the eval, reading failures and changing the app, so each run must save details for every individual case. Capture four things per case:

- the full transcript
- `model`
- `usage`, meaning the input, output and cache token counts
- the grade dict, which holds the grading result for that case

The loop depends on reading actual transcripts rather than pattern-matching on summary statistics, and a single printed number leaves you no failures to read. Extend your runner so that all four fields are persisted on every run before you begin iterating.